**How long should the movement's name and the philosophy be in the algorithmic-art skill?**

The name is 1-2 words and the philosophy is 4-6 paragraphs. Anthropic's `algorithmic-art` skill, in the `anthropics/skills` repository, has Claude write an algorithmic philosophy (a computational aesthetic movement later expressed in p5.js code) and begins by telling it to name that movement. The sample names it gives at that step are "Organic Turbulence", "Quantum Harmonics" and "Emergent Stillness".

After naming, Claude is told to articulate the philosophy itself. The skill sets the length at 4-6 paragraphs and describes the target as "concise but complete."